**Postmortem: a Claude Opus 5 search agent that stopped searching**

**Background.** A research tool built on the Claude API ran Claude Opus 5 in an agentic loop with many search calls. Thinking, the model's reasoning before it responds, is on by default for Claude Opus 5. To save tokens, an engineer added this setting:

```json
{"thinking": {"type": "disabled"}}
```

**First failure.** The requests ran at effort `xhigh` and returned a 400 error. Claude Opus 5 accepts disabled thinking only at effort `high` or below, and combining it with `xhigh` or `max` is rejected. The engineer lowered effort to `high`, and the error stopped.

**Second failure.** Occasionally a turn ended normally although no search had run. The model had written the tool call into its user-facing text instead of emitting a structured `tool_use` block. Because the leaked text stayed in the conversation history, later turns were affected too. Claude Opus 5 shows this artifact occasionally when thinking is disabled, most commonly on tool-heavy workloads such as search.

**Fix.** The team turned thinking back on and lowered effort to control token cost. This is the primary mitigation both for tool calls written as text and for internal XML tags that leak into the response. For most tasks, thinking enabled at `low` effort performs better than thinking disabled at similar cost.

**Alternative considered.** An integration that must keep thinking disabled can mitigate both artifacts with one instruction:

```text
When you use a tool, you may say a brief sentence first. If no tool can express what the user asked for, say so instead of guessing. Do not include internal or system XML tags in your response.
```

The wording stays general on purpose, because naming thinking tags specifically is less effective.